**Forum post: what keeps the loop from going on and on?**

"First time using the automatic tool loop in the Go SDK for the Claude API. My tools have approval checks that can refuse. Is there a setting that caps how long the whole thing keeps going, or do refusals handle that?"

The setting is `MaxIterations`, and you should keep it set. It is what bounds the loop in the beta tool runner (`BetaToolRunner`, `toolrunner` package). An approval check does a different job: it stops one piece of work. When a handler denies a call by returning an error, that error goes back to Claude as a `tool_result` with `is_error: true`. So use both together: the gate inside each handler decides whether a call's work runs, and `MaxIterations` puts a limit on the loop.